The agent-development skill, one of seven skills in the plugin-dev toolkit in the GitHub repository anthropics/claude-plugins-official, keeps two working example files in its `examples/` directory. The first, `agent-creation-prompt.md`, is a template for AI-assisted agent generation. The second, `complete-agent-examples.md`, contains full agent examples for different use cases. An agent in this setting is an autonomous subprocess in a Claude Code plugin that handles complex, multi-step tasks independently and is written as a Markdown file with YAML frontmatter.